Tomás, a designer who joined a product team last month, wants Claude to work with his team's feature plans. He has two questions before he starts: whether he can set it up alone, and how much of the workspace Claude will be able to view.

The Productboard connector listing in the Claude marketplace answers both. On setup, it says: "A workspace admin needs to turn on MCP access first." Tomás is not an admin, so his first step is to ask whoever administers his Productboard workspace to switch that access on. The connector cannot be used until then.

On visibility, the listing says: "Claude sees only what you can see in Productboard." Claude's view through the connector is therefore bounded by Tomás's own view. Anything in the workspace that is hidden from him is also outside what Claude sees when working for him.